**Q: ComponentTemplate vs. ComponentInstance in the email agent demo's UI design. Same thing?**

They are separate TypeScript types in the undated UI state proposal for the Claude Agent SDK email agent demo. A `ComponentTemplate` describes a component: it has an `id`, a `name`, an optional `description`, and a `stateId` that names the UI state (persistent, structured application data) the component uses. A `ComponentInstance` has three required strings: `instanceId`, `componentId` and `stateId`.

```typescript
interface ComponentTemplate {
  id: string;
  name: string;
  description?: string;
  stateId: string; // Which UI state this component uses
}

interface ComponentInstance {
  instanceId: string;
  componentId: string;
  stateId: string;
}
```

The only field they share is `stateId`. An instance carries no name or description of its own. Both types belong to a proposed design, not a confirmed implementation.